# Troubleshooting: Google Calendar is connected to Claude, but the task needs more

These entries are for people using the Claude apps who have connected the Google Calendar connector and want Claude to work with something other than their schedule.

**"I want Claude to go through my inbox."**
The Google Calendar connector deals with meetings, attendees, availability, events and invitations. Email has a connector of its own: Gmail, which lets Claude search your messages and analyze them. Add the Gmail connector for this request.

**"The information is in a different service altogether."**
Go to the Connectors directory at https://claude.ai/customize/connectors, look for a connector made for that service, and connect it. When the other service is an Outlook or Teams calendar, Microsoft 365 is the one to use in place of Google Calendar.

**"I administer our Google Workspace and need setup instructions."**
Claude's Google Workspace connectors come with setup steps meant for a Google Workspace admin. You will find them in the Claude support article "Use Google Workspace connectors", at https://support.claude.com/en/articles/10166901-use-google-workspace-connectors.

**"A colleague on our Team plan can't see Google Calendar in the list."**
On Team and Enterprise plans, Google Calendar stays out of the connector list until an Owner or Primary Owner enables it for the organization. Ask a person with one of those roles to turn it on.

**"Calendar is connected, yet this conversation isn't using it."**
Connecting happens once, and Claude can then use the calendar in any conversation where the connector is turned on. Select **+** at the lower left of the message box, find **Google Calendar** under **Connectors** or **Plugins**, and switch it on.